**Q: Where do I go with questions about our particular Claude Enterprise configuration? The Academy deployment course doesn't seem to give click-by-click steps.**

That's by design: the Claude Academy course "Deploying Claude Enterprise with Confidence" focuses on judgment, not mechanics. For step-by-step setup, use the help center articles that each lesson links to. For questions about your own Claude Enterprise setup, ask the account advisor, which is an AI assistant found in your organization settings. Note the condition: the account advisor is an option only if your organization has it, so check your organization settings to see whether it's there.